Suppose a script tries to promote a colleague to `membership_admin`, or to turn an `owner` into a standard `user`, in a Claude Enterprise organization. Both attempts come back as 400 errors. The administrative roles (`owner`, `membership_admin`, `primary_owner`) can be neither assigned nor changed over the Claude Admin API, and claude.ai organization settings is where they are managed. The same status code appears for role changes in organizations that let an identity provider control roles via advanced SSO or advanced SCIM provisioning. These rules govern the role-update endpoint, `POST /v1/organizations/users/{user_id}`.